A spreadsheet formula, input price times 0.1, is how a developer at a legal-research startup forecasts the cost of reusing cached prompts. It was written for Claude Haiku 4.5 and has just been dragged down across rows for larger models.

Prompt caching has no single read rate. A cache read costs a share of the model's base input price, and the share falls into three groups:

- **2.5%:** Claude Fable 5.2, Claude Mythos 5.2, Claude Fable 5.1, Claude Mythos 5.1
- **5%:** Claude Opus 5.6, Claude Opus 5.5, Claude Sonnet 5.6, Claude Sonnet 5.5
- **10%:** other models, such as Claude Haiku 4.5

The spreadsheet needs a per-model column. For Claude Fable 5.2, at $8 per million input tokens, the old formula gives $0.80, while the real read price is $0.20. Claude Opus 5.6, at $4, also comes to $0.20.